**Fourteen skills for Zilliz Cloud tasks**

Vector search, index tuning, collection schema and bulk import are among the Zilliz Cloud tasks handled by one set of 14 skills. The same set also reaches cluster lifecycle, backups, monitoring and role-based access control, abbreviated RBAC. All 14 skills come packaged in a single plugin for Zilliz Cloud management, which Zilliz makes and which the Claude plugin marketplace on claude.com lists under the name Zilliz.